**Besides serving my requests, might Anthropic process my data somewhere else?**

Just curious, really. Say I open a support ticket about our Anthropic API usage, or there's an incident on Anthropic's end. Where could my data be handled then?

**Answer:** It could be handled in countries where Anthropic or its affiliates operate. For commercial products such as the Anthropic API and Claude Enterprise, Anthropic may process data in those countries for internal processes. The examples Anthropic gives are safety-related review, product support and incident response, so both of your scenarios fit. This internal processing is in addition to traffic routing, which by default may go to select countries in the US, Europe, Asia and Australia. Data storage is in the US.